**Q: I'm new to the Python SDK and inherited this call. What exactly do I edit so it runs on Claude Sonnet 5.6?**

```python
client.messages.create(
    model="claude-sonnet-4-6",
    max_tokens=16000,
    thinking={"type": "enabled", "budget_tokens": 10000},
    messages=[{"role": "user", "content": "..."}],
)
```

Three things change. Update the model ID, replace the thinking budget with adaptive thinking (the model determines how much to reason), and add an effort level through `output_config`:

```python
client.messages.create(
    model="claude-sonnet-5-6",
    max_tokens=16000,
    thinking={"type": "adaptive"},
    output_config={"effort": "medium"},
    messages=[{"role": "user", "content": "..."}],
)
```

Besides `"medium"`, the effort value can be `"max"`, `"xhigh"`, `"high"` or `"low"`. Claude Sonnet 5.6 returns a 400 error for the old `enabled` budget form. No fixed rule converts 10000 tokens to a level, so start at `"medium"` and test two or three levels.